A PDF can be given to Claude from Java as base64 data or as a URL. The Claude Java SDK has a class for each case: `Base64PdfSource` holds the encoded string and `UrlPdfSource` holds the address. Whichever one fits is passed to `.source(...)` on `DocumentBlockParam.builder()`, optionally followed by a title.

```java
DocumentBlockParam fromUrl = DocumentBlockParam.builder()
    .source(UrlPdfSource.builder().url("https://...").build())
    .title("My Document")
    .build();

DocumentBlockParam fromData = DocumentBlockParam.builder()
    .source(Base64PdfSource.builder().data(base64String).build())
    .build();
```